**Our API gateway drops unknown headers. Which ones must pass through for Claude Managed Agents webhooks, and do they change on a retry?**

Allow these three, which come with every Managed Agents (beta) delivery:

- `webhook-id` matches the top-level `event.id` in the JSON body. It stays the same on every attempt for that event, so it works for deduplication.
- `webhook-timestamp` is set at the moment a particular attempt is signed. Each retry gets a fresh value.
- `webhook-signature` is the signature you verify against your endpoint's `whsec_` signing secret.

So across retries of one event, the ID holds steady while the timestamp moves. Don't read `webhook-timestamp` as the time of the event itself; the payload's `created_at` field gives you that.